`SELF_HOSTED_AGENT_PROXY_TLS_CERT_FILE` and `SELF_HOSTED_AGENT_PROXY_TLS_KEY_FILE` set up TLS at the listener of Claude Code's self-hosted Agent Proxy. They hold the paths of the listener certificate and its private key, and both must be set. `SELF_HOSTED_AGENT_PROXY_TLS_TERMINATED_IN_FRONT` (default `false`) is the alternative: set it to `true` when a load balancer or another proxy in front terminates TLS. Use only one of these two approaches.

```bash
# TLS at the listener
export SELF_HOSTED_AGENT_PROXY_TLS_CERT_FILE=/path/to/listener-cert
export SELF_HOSTED_AGENT_PROXY_TLS_KEY_FILE=/path/to/listener-key
```